The `/design` command lets users of Claude Code create, edit and sync Claude Design projects, since Claude Design, Anthropic's visual design tool, works inside Claude Code.

```
/design
```

Users can also simply ask for a design from the session they already have open, on desktop or in the terminal. When a design is ready to become software, it can be handed to Claude Code, which continues from the existing work instead of starting over from a screenshot.